The `notebook-review` command in the GitHub repository anthropics/claude-cookbooks, which reviews Jupyter notebooks and Python scripts, declares the tools it permits in a frontmatter field named `allowed-tools`:

```yaml
allowed-tools: Bash(gh pr comment:*),Bash(gh pr diff:*),Bash(gh pr view:*),Bash(echo:*),Read,Glob,Grep,WebFetch
```

Four of the entries are Bash patterns, covering `gh pr comment`, `gh pr diff`, `gh pr view` and `echo`. The other four entries are `Read`, `Glob`, `Grep` and `WebFetch`.